**Finance heard that Enterprise Frontier Safeguards is free, so they budgeted zero. Is that safe?**

Zero is too low. Anthropic doesn't charge for Enterprise Frontier Safeguards (EFS, in beta on Claude Platform), but EFS uses a storage bucket in your own cloud account, on Amazon S3 or Google Cloud Storage, and your cloud provider bills you for it. Expect charges for storage, reads, writes, and key operations, plus any applicable network transfer.

Look closely at that last item. Anthropic reads and writes your bucket from its own regions, and this can affect what you pay for network transfer. The budget line belongs under your cloud provider's bill.